Ten minutes before a faculty meeting, a department chair named Dr. Okafor realizes he has not read the long curriculum proposal sitting in his cloud folder. He wants the main points now, and he wants whatever notes he produces to end up beside his other files rather than stranded in a chat.

Two features of the Dropbox plugin for Claude cover both needs. Claude can read and summarize file content, provided the file is a supported one. The plugin also saves generated content and outputs directly back to Dropbox. Dr. Okafor could start with the example wording from the plugin's marketplace listing, "Summarize this Dropbox file and tell me when it was last modified," and then ask Claude in plain language to save the resulting summary to his Dropbox.